**Giving Claude Code the same view as the project's toolchain**

For Claude Code to work with exactly the files, dependencies and tools that a project's toolchain uses, it has to run where that toolchain runs. Placing it in the Docker container that already hosts the build tools, language servers and integrated terminal achieves this. The workspace in that container is the host repository, attached through a bind mount, and you keep opening and changing files in your editor the normal way. This arrangement is the dev container (development container) setup for Claude Code.